**We run one memory store per end user and want to record who owns each. Is there a place for custom tags, and can we search on them?**

There is a place for them, but you can't filter on it. A memory store has a `metadata` field, documented for the Anthropic Terraform provider's `anthropic_beta_memory_store` data source as a map of strings for your own use. Recording the end user a store belongs to is the documented example. One store holds at most 16 key-value pairs. Each key is 1 to 64 characters long, and each value is at most 512 characters. Lists can't be filtered by metadata. The data source exposes `metadata` as a read-only attribute of the store it retrieves.